# Rollout checklist: client-side settings for Claude Code behind an LLM gateway

Some gateway behavior is controlled from the developer's Claude Code configuration. Review these items before distributing settings.

**Declare the real context window.** If the gateway exposes a model under an alias, that ID is one Claude Code doesn't recognize. Since v2.1.323, the default assumption for such an ID has been a 1M token context window. A client-side setting corrects the window for a gateway or custom model ID, so declare the real size when it differs.

**Map aliases to known models.** An alias gets the capabilities of the model behind it through a `modelOverrides` entry that maps the model's Anthropic ID to the alias. Put the entry in the settings you distribute. This setting and the context window setting both apply whichever connection method a developer uses.

**Opt in to gateway hint headers.** These per-request routing hints need v2.1.273 or later. They are on by default only for a direct Anthropic API connection. A custom base URL leaves them off, since a proxy that refuses unknown headers would fail the request. Enable them in managed settings:

```json
{
  "env": {
    "ANTHROPIC_BASE_URL": "https://llm-gateway.example.com",
    "CLAUDE_CODE_GATEWAY_HINT_HEADERS": "1"
  }
}
```

Other backends, among them Amazon Bedrock, Google Cloud's Agent Platform, Microsoft Foundry, and Claude Platform on AWS, need the same `1`. Setting `0` disables the hints everywhere.

**Expect custom headers.** Headers that developers set in `ANTHROPIC_CUSTOM_HEADERS` appear on requests too. Under company sign-in, though, a custom `Authorization` or `x-api-key` header is dropped by Claude Code.